Someone pasted the wrong session ID into a bakery's flour forecasting script, and it reconnected all night without complaint. The week before, the same script had crashed on a brief network drop.

A Python client for a Claude Managed Agents session created with async tools (`async_tools={"type": "enabled"}`) should sort failures into two groups. HTTP 400, 401, 403 and 404 are fatal and get raised. Every other `anthropic.APIError` leads to a one-second pause and a fresh connection. So does a stream that closes before the turn ends, which the server can do without an error after several minutes with no event.

```python
while True:
    try:
        with client.beta.sessions.events.stream(session.id) as stream:
            ...  # read the history, then the stream; return when the turn is over
    except anthropic.APIError as error:
        if getattr(error, "status_code", None) in (400, 401, 403, 404):
            raise
    time.sleep(1)
```

Using `getattr` with a `None` default sends an error that has no status code down the retry path.